**Decision guide: which Leadfeeder skill fits once a company is chosen**

The Leadfeeder plugin for Claude ships six skills that run from first signal to saved account: Getting Started (`a-getting-started`), Daily Visitor Brief (`daily-visitor-brief`), Visitor Company Brief (`visitor-company-brief`), Find My Buyer (`find-my-buyer`), Outreach Companion (`outreach-companion`) and Add to Pipeline (`add-to-pipeline`). This guide covers the last three, which act on a company or contact that the user names.

**If you know the company but not the person,** the fit is Find My Buyer. It picks out the best 1–5 contacts to reach out to at the named company and ranks them by Buyer Persona fit and visit identification. Its result also includes a buying-committee coverage read, a view of which departments are covered.

**If you are preparing a personalised message,** the fit is Outreach Companion. Given a named contact or a named company, it gathers visit context and recent signals, then returns structured talking points for the outreach.

**If you want to action the company in Leadfeeder,** the fit is Add to Pipeline. It can tag the company, add it to a list, or do both. The skill's description gives requests of this kind as examples:

```
tag Acme as Hot Lead
add Acme to my DACH-Enterprise list
mark Acme as Tier-1
```

Find My Buyer and Outreach Companion return information to work from, namely contacts and talking points, while Add to Pipeline records a tag or list entry in Leadfeeder.